**Q: Compliance formula in the anthropics/healthcare clinical-trial-protocol skill?**

There are two versions, both belonging to protocol Section 6.5 (Study Intervention Compliance) and included only where a calculation is applicable. The general formula counts doses:

(Actual doses taken / Expected doses) × 100%

For continuous dosing, the skill counts days instead:

Compliance = (Days with medication taken / Total days in period) × 100%

As an illustration, a participant who took 45 of 50 expected doses would be at 90%, and a participant on continuous dosing who took medication on 21 of 28 days would be at 75%. The formulas come from Step 3 of the skill, which Anthropic publishes in its GitHub repository anthropics/healthcare for drafting preliminary drug and device trial protocols with Claude Code.